`workspace_id_required` is the reason that the Claude Console authentication history shows when a Workload Identity Federation exchange omits `workspace_id` although the federation rule is enabled for all workspaces or for more than one. The caller sees `401 authentication_error`. Supply the `wrkspc_...` ID that the token should be scoped to, through the `ANTHROPIC_WORKSPACE_ID` environment variable or, on a raw request, the `workspace_id` body field. With the `ant` CLI, put `workspace_id` in a federation profile and set `ANTHROPIC_PROFILE` to the profile's name.